A budget template with variance calculations, a project tracker with automated dashboards, or a financial model with scenario analysis can be requested from Claude by describing it. Anthropic named these three on September 9, 2025 as examples of spreadsheet building, and said that Claude creates such a spreadsheet with formulas that work and with more than one sheet. The feature behind this is Claude's file creation.